Capping Claude's reasoning at a preset token count is no longer possible on Sonnet 5+, Opus 4.7+, or Fable / Mythos 5, 5.1 and 5.2: such a request fails with HTTP 400. One generation earlier, on Opus 4.6 and Sonnet 4.6, the option is deprecated rather than removed. In the Claude API Java SDK the call in question is `ThinkingConfigEnabled.builder().budgetTokens(N)`. Its replacement on every model named here is `ThinkingConfigAdaptive`, which leaves the timing and amount of thinking to Claude.

```java
// 400 on Opus 4.7+, Sonnet 5+, Fable / Mythos 5/5.1/5.2
.thinking(ThinkingConfigEnabled.builder().budgetTokens(N).build())

// use instead
.thinking(ThinkingConfigAdaptive.builder().build())
```